**`mcpPersistentAlwaysAllowEnabled: false` in Code sessions (Claude Desktop)**

`mcpPersistentAlwaysAllowEnabled` is a Claude Desktop managed configuration key whose `false` value gained a wider reach in v2.42304.0 (2026-10-15). From that release, `false` also applied to Code sessions in three places: on the device itself, in WSL (Windows Subsystem for Linux), and over SSH.